Sofia leads a small team whose agent customizations are scattered: a specialist agent definition, an event handler, a connection to an external tool and several procedures. She wants one shareable bundle and needs to know where each piece goes.

A Claude Code plugin is that bundle, and the Claude Agent SDK loads it from a local path. Its directory can include:

```text
my-plugin/
├── .claude-plugin/
│   └── plugin.json
├── skills/
│   └── my-skill/
│       └── SKILL.md
├── commands/
│   └── custom-cmd.md
├── agents/
│   └── specialist.md
├── hooks/
│   └── hooks.json
└── .mcp.json
```

`.claude-plugin/plugin.json` is the optional manifest. Agent Skills go in `skills/`, while `commands/` holds skills as flat `.md` files; new plugins should use `skills/`. Custom agents live in `agents/`, event handlers in `hooks/hooks.json`, and MCP (Model Context Protocol) server definitions in `.mcp.json` at the plugin root.